`--accept-command <sha256>` on the Claude Code command `claude plugin update` accepts one specific marketplace-declared command, in place of `-y`. The value is the `sha256` that a previous `--json` run reported in its `shownCommand` object.

```bash
claude plugin update formatter@my-marketplace --json
claude plugin update formatter@my-marketplace --accept-command <sha256>
```

The flag requires Claude Code v2.1.271 or later, can't be combined with `-y`, and has no effect inside a Claude Code session. If the command, plugin, or marketplace catalog changed since the display, the hash is not accepted and the command is shown again.